At least half of every round's questions to workers, rounded up, have to go after something the run has already marked as unresolved, whether in a result file, as an OPEN ledger claim or as a gap in the running summary. The aim is to settle the matter (prove, refute, or reduce to something strictly easier) and not to survey, re-derive known ground or polish the document. These questions name their target and open with the exact line `kind: attempt`. In `/math-proof:siege`, from Anthropic's math-proof plugin, the requirement is called the targeting rule.